A support engineer at an online retailer lets agents view a customer's browser alongside them through Zoom's Cobrowse SDK. One morning a session fails with an error she does not recognize, and she wants Claude's help working out what it means.

The partner-built Zoom plugin in the anthropics/knowledge-work-plugins repository helps plan, build and debug Zoom integrations. Its `cobrowse-sdk` skill has a page for this case, `troubleshooting/error-codes.md`, titled "Error Codes Troubleshooting". The instruction there reads: "Use official API guidance and startup diagnostics to map error behavior."

The page lists no codes of its own and points to two places instead: an Error Codes Reference and the official API documentation. Claude is told to work out how the error behaves from two kinds of evidence, the official API guidance and the diagnostics from startup.